Two nearly identical messages about a jammed bike lock reached a bike-share company a month apart. The first went to the hardware team and the second to account support. The developer who maintains the Claude-based ticket router wants to know whether this was a one-off.

The measure that answers this is classification consistency: how consistently Claude classifies similar tickets over time. It is crucial for keeping routing reliable.

To measure it, the developer assembles a set of standardized inputs, meaning fixed sample tickets such as the jammed lock, a double charge and a missing ride receipt. He runs the model on that same set periodically and compares the labels from one run to the next. The target for ticket routing with Claude is a consistency rate of 95 percent or higher, so in a set of 200 tickets, at least 190 should be classified consistently.